**Which numbers is the root-cause-capa skill tied to?**

The root-cause-capa skill in the Claude for Manufacturing plugin names two metrics: CAPA closure time and first-pass yield. CAPA stands for corrective and preventive action. The skill reads sensor history, inspection measurements, maintenance records and prior tickets onto one verified timeline, proposes ranked candidate causal chains and drafts the 8D corrective action report. It covers the step between "we found a bad part" and "we fixed the reason," and CAPA closure time and first-pass yield are the metrics listed for that work.